After running her setup program, the developer of a wedding-seating planner has nothing to paste into her config file. The Rust code did create the Claude agent and the place it runs in, but it threw away what the two calls returned.

Both create calls of Claude Managed Agents (beta) hand back what she needs. In the Rust SDK they are async, so each is followed by `.await?`, and each result has an `id` field:

```rust
// env_params: EnvironmentCreateParams, agent_params: AgentCreateParams
let environment_id = client.beta().environments().create(env_params).await?.id;
let agent_id = client.beta().agents().create(agent_params).await?.id;
```

The first `id` is the environment ID and the second is the agent ID. These are the values to store. Agents are persistent and are referenced by ID afterwards, so the planner reads the saved IDs when it starts a session and does not create the resources a second time.